`/pre-meeting`, the client review prep skill of Anthropic's Claude for Financial Advisors plugin, tells Claude to extract four things from email with the client household. The first is open requests or questions the client is waiting on. The second is commitments the advisor made, such as "I'll get you that Roth analysis". Third come life events that were mentioned: a job change, a new grandchild, a home purchase, health or an inheritance. The fourth is tone or sentiment, meaning anything that suggests concern or dissatisfaction.